A release checklist that fills itself out as tasks finish, a dashboard that can be filtered and sorted, a system explainer and a walkthrough of a pull request are all pages that a coding session can produce and keep current while it works. Each is an interactive web page that teammates can open and explore. Claude Code calls such a page an artifact, and Anthropic announced support for artifacts on June 18, 2026.